**Negotiated terms change how HIPAA readiness is enabled**

Eligible organizations that accept Anthropic's standard Business Associate Agreement (BAA) can enable HIPAA readiness for the Claude API themselves in the Claude Console. An organization that requires custom or negotiated BAA terms takes another route, in which executing the agreement and turning on HIPAA readiness are Anthropic's tasks. That route starts with the Anthropic sales team. Because HIPAA readiness is enforced at the organization level, general-purpose API access needs its own separate organization.